A point-of-sale vendor ships one Rust installer to each restaurant it signs up, and it has decided that the installer must also prepare the Claude agent that reconciles the day's receipts. The developer wonders whether those calls should go in the installer or in the service that runs every evening.

They go in the installer. Claude Managed Agents (beta) recommends defining agents and environments as version-controlled files synced with `ant apply`. Where creation has to happen in code instead, it belongs in a setup step, and the returned IDs are stored for reuse, because agents persist.

```rust
// setup only; env_params and agent_params are the create params built earlier
let environment_id = client.beta().environments().create(env_params).await?.id;
let agent_id = client.beta().agents().create(agent_params).await?.id;
// save both IDs in the installation's own configuration
```

The evening service reads the two IDs back and never creates either resource again.